In "Enterprise Readiness: A CISO's Guide to Deploying Claude," an on-demand webinar, Anthropic groups the controls in Claude Enterprise into families and names four that matter: identity and access, data governance, audit logging, and admin policy. The webinar also goes over what's new in these controls and how the security tools an organization already runs can plug in.